Mei teaches a course in which students build Claude Managed Agents agents, and one assignment says the agent may fetch links from a single custom tool and no other. To grade it, she needs to read back each agent's short list of permitted tools.

She uses the Anthropic Terraform provider, in public beta, and its `anthropic_beta_agent` data source. The web_fetch tool's URL settings sit at `tools.agent_toolset_20260401.configs.web_fetch.url_sources`. There, `client_tool_results` (custom tools) and `server_tool_results` (web_search and web_fetch) each have an `only` attribute, whose read-only `tools` list names the tools whose results contribute URLs.

The `only.tools` list runs from 1 to 128 entries, with no two sharing a name. A student who wants no tool's results to count cannot express that with an empty `only.tools` list, which is rejected. The way to allow no tool's results is "none".